Stefan, who builds audio utilities, asks Claude to click through his app for the first time. A request for system permissions appears in place of any clicking, and he isn't sure what the two items are for.

Computer use in the Claude Code CLI depends on two macOS permissions, requested the first time Claude tries to use the computer. Accessibility lets Claude click, type and scroll. Screen Recording lets Claude see what is on the screen. The prompt has links that open the relevant System Settings pane. Stefan grants both, returns to the prompt and selects **Try again**. macOS may require a restart of Claude Code once Screen Recording has been granted. Accessibility varies by release: macOS 27.0 to 27.2 lists it as **Device Control and Data Access**, while macOS 27.3 or later grants it under **System & App Protection Override**.